# Handover Memo: The Nightly Changelog Batch on the Claude API

You are inheriting a job that checks our product guides against vendors' current changelogs. It uses web search, a server tool that the Claude API executes for us.

**Why a batch.** Every Claude server tool supports batch processing. Checking many documents against current sources is one of the common batch workloads, along with enriching a dataset from the web and running analysis code over many files.

**The tool definition.**

```json
{
  "type": "web_search_20260209",
  "name": "web_search",
  "allowed_domains": ["example.com/changelog"]
}
```

**No `code_execution` entry is missing.** The `_20260209` and later web search and web fetch versions filter results through internal code execution, called dynamic filtering, and the API provisions it automatically when filtering runs. Both tools share one execution container. Should you add a `code_execution` tool, use `code_execution_20260120` or later, since older ones are rejected alongside these web tool versions.

**If you add web fetch.** Do not reuse the entry above. The path works for search, where `example.com/changelog` also matches `example.com/changelog/v2`. Fetch matches on the domain only, so that entry would match nothing there.

**Paused results.** The API runs tool calls in a server-side agentic loop. Batches use the same loop as synchronous requests, but each turn gets a higher iteration limit. A request that reaches it ends with `stop_reason: "pause_turn"` and is unfinished. Submit a follow-up request containing the returned content. If the request enables Resumable Messages, which are in beta, continue in a later batch and send the result's resumption token with the paused content.